**Why does the Bedrock course bother with a tool for adding days to a date? Surely the model can just do that math itself.**

Not reliably enough to depend on. Claude Academy's "Claude with Amazon Bedrock" course includes the `add_duration_to_datetime` tool because adding a duration to a date and time is a task it treats Claude as imperfect at. The calculation is handed to a Python function that Claude can call.

That function covers date arithmetic across various time units, with branches for units such as "seconds", "days" and "months". In the course's example, a doctor's appointment 100 days away, this tool takes the date returned by `get_current_datetime` and adds the 100 days. The reminder is then created for the calculated date.